`409 plugin_name_taken`, returned when you resend a failed Create a plugin request in the Claude Platform Plugins API, may point to a plugin that your first attempt made. If the response has a `details.plugin_id`, get that plugin. Go on with it when two conditions hold: it is yours (its `created_by` is an `api_actor` with your key's `api_key_id`), and its `created_at` is not earlier than your first attempt. Allow for a difference between your clock and the server's. In any other case, follow the Plugins API's error guidance for `plugin_name_taken`.